**Q: What does the reorder report from the small-business plugin's inventory-planner skill actually look like? Is it a chat message or something more visual?**

You get both. Anthropic's inventory-planner skill tells Claude to render the buy list as an HTML artifact in the house artifact style, defined in `../../shared/artifact-style.md`. The artifact has a stockout table sorted by stockout date, with mono tabular-nums numerals, and urgency status pills reading order now, order soon, fine, or past the point of no return. It also includes a reorder panel with quantities and dollar totals, and a slow-movers section showing the cash tied up in those items. The chat summary is kept alongside it; in the skill's words, the artifact is "the full picture, not the only one."